Hannah, a partner in a small design agency, wants to check the arithmetic behind her overview: how late payments are grouped, whether there are enough deals ahead, and what revenue is compared with.

Step 2 of the business-pulse skill, in Anthropic's small-business plugin, computes three metrics.

**AR aging** (accounts receivable aging) groups open QuickBooks invoices by days since the due date: 0–30, 31–60 and 61+.

**Pipeline coverage** is the HubSpot weighted pipeline divided by the monthly revenue target.

**Revenue trend** compares this month's QuickBooks revenue with the prior month, or 7 days of PayPal/Square with the prior 7 days.

An invoice of Hannah's that is 45 days past due therefore falls in the 31–60 group, and one that is 70 days past due falls in 61+.